A retail chain's staff set up recurring Claude jobs that summarize store reports overnight, and a developer is building a dashboard of what those unattended jobs did. Her first plan is to ask each store manager to paste in the results by hand.

The Compliance API on Claude Platform, whose session endpoints are available only to Claude Enterprise organizations, covers this case. Its remote session list, the read-only listing of sessions that run in the cloud, returns cloud runs of Cowork scheduled tasks. That includes tasks that users create in the unified Claude experience, so those runs come through the same list.

She calls the list with a Compliance Access Key that has the `read:compliance_user_data` scope, then retrieves each run's transcript through the remote session endpoints. An Admin API key (`sk-ant-admin01-...`) would get 403 Forbidden.